Translators using a subtitle-editing tool keep switching browser tabs. The tool's Claude API helper suggests phrasing, yet the glossary service and the video-hosting service they rely on sit elsewhere, out of its reach. The lone developer wants to know what could widen the helper's range.

Remote MCP servers address this on Claude Platform. They use the MCP protocol to offer remote access to various services and tools, and a developer connects to them with the Anthropic MCP connector API. The gain reaches two groups: the developer has more capabilities to build with, and end users, here the translators, can do more with Claude.

For each service that offers such a server, the developer reads its documentation, secures credentials and follows the provider's instructions. Before connecting, the developer reviews the third party's security practices and terms and proceeds only with servers worth trusting.